**Q: Is it right that about eight in ten businesses planned to go past basic automation with AI agents in 2026?**

Yes. The 2026 State of AI Agents Report on claude.com found that 81% of organizations planned to move beyond simple task automation toward more complex AI projects in 2026. Enterprises led the shift at 87%. The 81% figure is an aggregate labeled "Using AI agents for multi-step tasks," drawn from a question about each organization's plans for building AI agents over the next year. Within it, 39% expected to develop agents for multi-step processes within single departments, and 29% planned to deploy agents for cross-functional projects spanning multiple teams or departments.